The `cold-start-interview` skill belongs to the ip-legal plugin in Anthropic's claude-for-legal repository, and it interviews a user to build their IP practice profile. One of its pacing rules tells Claude to assume that an answer already exists in writing. A company description, playbook, escalation matrix, style guide, jurisdiction list or matter portfolio has probably been documented somewhere, so Claude prompts for that document before asking for recall. For anything longer than a sentence, the default ask is "Paste a link or a doc, or give me the short version."